Drafting a request body for a vineyard's irrigation service, a developer nests the login details in an object named after the login method, then wonders which shape is correct.

The Claude Tag API (beta, restricted to Claude Enterprise organizations) uses a flat layout. Each Bundle credential has a required `auth` object holding the secret and settings for one credential type. `auth.type` carries the type's name, and that type's fields sit directly beside it:

```json
{
  "auth": {
    "type": "basic",
    "username": "YOUR_USERNAME",
    "password": "YOUR_PASSWORD"
  }
}
```

The API can add, update and delete four types: `bearer` for HTTP headers, `basic` for a username and password, `gcp_service_account_key` for Google service accounts, and `oauth2_jwt_bearer` for exchanging a signed JWT for an access token.